Code that handles raw screen-share frames in the Zoom Video SDK must not block, because it executes on the SDK's thread. The rule covers frames delivered through the raw data pipe (`IZoomVideoSDKRawDataPipe`), which apps use when they process a shared screen themselves. The Zoom plugin's Windows screen-share subscription guide states it in a comment, "This runs on SDK thread - don't block!", placed inside the example function declared as `static void ProcessShareFrame(YUVRawDataI420* frame)`.